**"Covered Model": what the label asks of a Bedrock caller**

"Covered Model" is the label for Claude models, Claude Opus 5.6 among them, that come with a data retention requirement. On Amazon Bedrock, the label means you confirm that your account meets the requirement first and send requests second. The requirement is 30-day retention, unless you qualify to use the model with zero data retention. For Claude Opus 5.6, an account passes in one of two ways: it runs in a retention mode that keeps prompts and responses, such as `aws_review`, or Anthropic or AWS has confirmed it for zero data retention.